**Claude Code worktree also recorded by another finished session**

This variant of the unpushed-commits refusal appears when you delete a Claude Code background session and the message says that another finished session also records the same worktree. In this case a repeated delete attempt does not discard the worktree. Push the unpushed commits first, and after that try deleting the session again, for example with `claude rm <id>`.